`medium` and `low` sit below the default `high` effort on Claude Sonnet 5. Effort, set as `output_config.effort` in the Messages API, determines how many tokens Claude spends on a response. `medium` is the cost-saving step down from the default, and it is comparable to Claude Sonnet 4.6 running at `high` effort. `low` targets high-volume or latency-sensitive workloads and suits chat and non-coding use cases in which faster turnaround is the priority.